**Running a Claude Fable 5.1 coding loop without beta headers: what changes and what stays**

Some teams call the Claude API without enabling betas. Such a harness can still encourage Claude Fable 5.1 to group independent tool calls, meaning calls that don't need each other's output, into one response. The prompt is a single sentence at the end of the current request: "First privately list what you need next; then request every item that doesn't depend on another's result in this one response."

**What changes: the position of the sentence.**

| Setup | Where the sentence goes |
|---|---|
| Beta `mid-conversation-system-clear-at-2026-08-21` enabled | In a turn-scoped system message (`role: "system"`, `clear_at: "next_user_message"`) right after the user message with the tool results |
| Beta not enabled | In a text block inside that user message, after the `tool_result` blocks |

**What stays: handling the assistant turn.** In Python, the reply returns to the history untouched, thinking blocks and all, and the loop exits on any stop reason other than `"tool_use"`:

```python
messages.append({"role": "assistant", "content": response.content})
if response.stop_reason != "tool_use":
    break
```

**What stays: answering the calls.** Batching means that a response may request several tools at once, so the client cannot stop at the first one it finds. It walks through `response.content`, acts on each block for which `block.type == "tool_use"`, and takes that call's arguments from `block.input`. Every call yields one `tool_result` block carrying `"tool_use_id": block.id`, and the blocks are gathered into one user message. In the setup without the beta, the text block is the last addition to that message.